Deal sourcing and diligence are the purpose of one of Anthropic's five finance plugins for Cowork. By Anthropic's account, Claude can use it to go through large sets of documents, pull out financial data in standardized form, model scenarios, and score each opportunity against investment criteria. The plugin designed for this work is the private equity plugin.